# Decision guide: convert or optimize with the NVIDIA FLARE plugin

The NVIDIA FLARE (NVFLARE) plugin for Claude lists six included skills: `nvflare-autofl`, `nvflare-autofl-report`, `nvflare-convert-huggingface`, `nvflare-convert-lightning`, `nvflare-convert-pytorch` and `nvflare-diagnose-job`. The questions below separate optimization from conversion, with attention to Hugging Face and Lightning code.

**1. Is there already an NVFLARE job, and is the goal to optimize it?**
If so, choose `nvflare-autofl`. The listing describes it as agent-assisted Auto-FL optimization of an existing NVFLARE job, and names three settings: simulation, POC, and production.

**2. Is the task one that `nvflare-autofl` rules out?**
Its description says: "Do not use for code conversion, diagnosis-only work, or deployment setup." Training code that still has to become a federated job is a conversion task, so continue to the next questions.

**3. Does the code use Hugging Face Transformers Trainer or TRL SFTTrainer?**
Choose `nvflare-convert-huggingface`. It produces an NVFLARE federated job from that existing code by means of `flare.patch(trainer)`, local validation, and job export.

**4. Does the code use PyTorch Lightning?**
The relevant skill is `nvflare-convert-lightning`. It works through the Lightning Client API patch, local validation, and job export to convert existing Lightning training code into an NVFLARE federated job. Its description adds a condition: "use only when the request names federated/NVFLARE".

**5. Does none of these apply?**
The remaining three skills cover plain PyTorch conversion (`nvflare-convert-pytorch`), job failure questions (`nvflare-diagnose-job`), and Auto-FL campaign reports (`nvflare-autofl-report`).